`mcp__plugin_<plugin-name>_<server-name>__<tool-name>` is the naming format for tools that a Claude Code plugin's Model Context Protocol (MCP) server provides. The prefix is added automatically and contains the plugin's name followed by the server's name. The plugin-dev mcp-integration skill illustrates the format with a plugin called `asana` and a server called `asana`, and gives the full name as `mcp__plugin_asana_asana__asana_create_task`.